Dana, in-house counsel at a logistics firm, starts setting up her new legal assistant from inside a project folder. The vendor contracts she wants reviewed are in Downloads, and she wonders whether they can be read from there.

The cold-start-interview skill, the setup interview of the ai-governance-legal plugin in Anthropic's claude-for-legal GitHub repository, tells Claude to check this before the orientation. If the working directory is inside a project rather than the home directory, Claude warns once that the plugin may be project-scoped, meaning it can read only files in that directory.

Claude then asks Dana to confirm one of two routes before proceeding. She can continue with project scope and move her files into the folder, or pause and reinstall user-scoped, following QUICKSTART.md. When the working directory is the home directory, the check is skipped silently.